**Checking the instructions a subagent actually got**

A worker in a Claude Managed Agents (beta) multiagent session returns something off target, and the developer wants the coordinator's exact wording. The session-level (primary) stream records each task and follow-up that the coordinator dispatches: the text is in `content`, the recipient in `to_agent_name` and `to_session_thread_id`. On another thread's stream the same event type describes that thread's outgoing messages instead, since the sender is always the stream's own thread. Filter for `agent.thread_message_sent`.